Keeping Claude in character is a prompting goal for role-based applications, meaning applications where Claude plays a defined persona such as an enterprise chatbot. Maintaining that character consistently takes deliberate prompting. Two techniques serve it: using the system prompt to set the role, and preparing Claude for possible scenarios by listing common situations together with the responses expected in each.